**Q: Which plan do I need to set up a Claude profile, and what do I lose if I drop to Pro or Max afterward?**

You can create a Claude profile, your page at claude.ai/u/your-username, only on an Ultra plan, where profiles and usernames are in beta. The Free plan can't create one.

If you already have a profile and change plans, you keep your username, and a public profile stays public. What changes on Pro or Max is artifact management: you can remove artifacts from your profile page, but you can't add new ones or update the ones already there.